`console.url` is the setting to fix when risk detection emails from a self-hosted Claude Managed Agents server have no link to the console: set it and apply the change. A missing email is a different problem. If an email was due and didn't arrive, send a test email, and search the server log for `risk detection email` and `refused some addresses`.